**Q: The case was flagged as `cyber`, but our reviewers think the problem is fraud. Do I have to echo back the categories Anthropic assigned, and how many can I list?**

You don't have to echo them. In the Claude API's beta Respond to Review Case endpoint (`POST /v1/compliance/review/cases/{case_id}/respond`), the `policy_categories` array lists the policy categories that you found violated, and they need not match the compliance review case's own. Send one to four values when `determination` is `violation`, and send none when it is `no_violation`. Each value can appear only once.

```json
{
  "determination": "violation",
  "policy_categories": ["fraud"]
}
```